A freelance developer has a native C++ class that her client's C# program must be able to create and call. She needs a starting shape for the code in between.

Pattern 1, Basic Wrapper Structure, in the Zoom plugin's UI Integration Guide for Zoom Video SDK Windows (Anthropic's knowledge-work-plugins repository) has exactly this goal. It uses C++/CLI to define a `public ref class`, a managed class usable from C#, that holds a raw pointer to the native object. The `.h` file only forward-declares the native type, which hides it from C#:

```cpp
// MyWrapper.h
class NativeClass;  // Don't #include native headers here!

public ref class ManagedWrapper {
private:
    NativeClass* m_pNative;  // Raw pointer to native object
public:
    bool Initialize();
};
```

Native SDK headers are included only in the `.cpp` file:

```cpp
// MyWrapper.cpp
#include "native_sdk.h"  // Include native headers in .cpp only!
```